Adding Sign in with Claude (beta) to an application changes how users arrive and how they log in. People can sign up from inside Claude when they add a connector that has a Verified listing, which brings in new users. Drop-off at sign-up falls because a newcomer uses a Claude account and doesn't create a separate login. The same account also works from the developer's connector and from the developer's app or website.